**What do I do with `multiagent_20261001` agents before leaving 0.20.0?**

*Experienced operator here. Several agents use the `multiagent_20261001` type on self-hosted Claude Managed Agents 0.20.0. Does the prior release handle it, or do I have to edit them before redeploying?*

Edit them, and do so while 0.20.0 is still running. Left as they are, those agents either have their sessions refused by the old release or lose their subagents there. The fix depends on the agent:

* **It has subagents:** switch its `multiagent` type from `multiagent_20261001` to `coordinator`.
* **It has no subagents:** remove `multiagent` from the agent altogether.

Once every affected agent has had one of these two changes, continue toward redeploying the old release.